# The Life of One Linked Google Cloud Project, Stage by Stage

A linked cloud account is an AWS account, Google Cloud project, or Azure subscription that an organization has proved it administers, so that its Anthropic programs can apply there. Following one Google Cloud project shows how a link changes over time.

**Stage 1: Linking.** The organization enters the project's ID in the Verification Portal, where organizations request Anthropic's programs. A project admin runs a short setup in Google Cloud, and the portal checks the result. The opening step of setup is a check for reasons to wait.

**Stage 2: Linked.** Nobody except an administrator of the project could have run that setup, which is why Anthropic accepts the project as the organization's. Granting verification access gave Anthropic read access. That access differs by cloud, and the organization can remove it later.

**Stage 3: Refresh.** Later, the team sets up Claude Models on Google Cloud (Anthropic managed) in the same project. A refresh verifies the project again and links its new Claude Platform organization to the team's organization. The team checks for reasons to wait first, because it cannot undo that link itself. It then opens the project on the **Linked accounts** page and clicks **Refresh**. The same action covers Claude Platform on AWS set up after an AWS account was linked. The button appears only for AWS accounts and Google Cloud projects linked with the steps in "Link a cloud account", so an Azure subscription never shows it.

**Stage 4: Leaving.** Suppose the project passes to a different Anthropic organization. An account can be linked to one organization at a time, and only Anthropic can move or unlink it.